**`navigate` is the only call the URL policy sees**

`navigate` is the browser toolset member that opens a URL, and the beta toolset in the Anthropic Python and TypeScript SDKs runs your URL policy (`url_policy`, TypeScript `urlPolicy`) on that call's URL alone. Traffic that starts any other way skips the check. A clicked link, a submitted form, a redirect, or an image or script embedded in an allowed page can each contact a host that the policy would turn down. Those hosts have to be blocked with egress rules on the browser's container.